A platform engineer's nightly script against the Claude Security API has started failing, and he suspects that the teammate whose credential it uses has withdrawn it. The teammate is on a flight, so he looks for a record instead.

Personal access tokens for the Claude Security API leave traces in the Compliance API activity feed. `claude_security_access_token_created` is recorded when a user creates such a token, and `claude_security_access_token_revoked` when a user revokes one of their own.

```
GET /v1/compliance/activities?activity_types[]=claude_security_access_token_created&activity_types[]=claude_security_access_token_revoked
```

An empty result does not clear up his suspicion. Some revocations are not recorded, such as those made outside Claude Security, so a token can be revoked without a matching entry. For the same reason, subtracting revocations from creations does not give a dependable list of working tokens.